**`isTextBox`, `margin` and `addNotes` in `pptxgenjs`**

`isTextBox: true` is needed on every `pptxgenjs` `addText` call that has no `placeholder`, according to Anthropic's `pptx` skill (anthropics/skills on GitHub). Without it the shape lacks `txBox="1"`, and screen readers announce the text as a "graphic" instead of a text box. Text boxes also have built-in padding, so `margin: 0` is required whenever text must align with a shape, line or icon at the same x. Speaker notes are plain text added once per slide with `slide.addNotes`, never placed in a text box on the slide.

```js
slide.addText("…", { isTextBox: true, margin: 0 });
slide.addNotes("...");
```